Data that falls under the U.S. Department of State's International Traffic in Arms Regulations must not be stored in or processed through registry.modelcontextprotocol.io. An activity is likewise off limits there if using the service, or a failure of the service, could cause death, personal injury or damage to the environment. Developers of Model Context Protocol (MCP) servers accept both restrictions by accessing and using the preview service, under the Official MCP Registry Terms of Service.